**Q: What actually flips on at the moment our organization is granted EFS access, and is there a toggle to hand it back?**

Getting access to Enterprise Frontier Safeguards (EFS, in beta on Claude Platform on AWS) turns on the Compliance API for your organization. It doesn't turn on EFS for any workspace; an Organization Admin does that separately, one workspace at a time. As for handing it back, there's no self-service way to undo the step. To remove your organization's access, you contact your Anthropic account team. Make sure the people responsible for your organization know about the Compliance API change before access is granted.